A build engineer operates Claude Code's self-hosted runner. One session uses two repositories that would both check out to a folder named `website`, and his setup script assumes a single folder with that name. He finds a `website-2` folder next to it.

Claude Code 2.1.319 (November 6, 2026) changed `CLAUDE_RUNNER_CHECKOUT_PATH` on the self-hosted runner so that each repository in a session gets its own folder. A folder name already taken in the session gets `-2`, `-3` and so on at the end. Three repositories with the same folder name would produce:

```
website
website-2
website-3
```

The suffix appears only when the name is already taken within that session. He updates his script so that it expects a separate folder for each repository.